Three sign-in problems tied to an organization pin can stop Claude Code at startup, and the TypeScript Agent SDK (v0.3.274 or later) names each in the result's `startup_failure_reason` field. A sign-in from an organization the pin doesn't permit yields `org_pin_mismatch`. If the organization can't be checked against the pin, perhaps because the network failed or the token was revoked, the value is `org_verify_failed`. An API key, auth token, or `apiKeyHelper` configured where managed settings demand a first-party or Cloud gateway sign-in produces `org_pin_api_key_conflict`.